**`network_mode: "service:mcp-proxy"` in the MCP tunnel compose file**

`network_mode: "service:mcp-proxy"` puts the cloudflared container in the network namespace of the `mcp-proxy` service. It appears in the Docker Compose file for MCP tunnels on Claude Platform (research preview), where cloudflared forwards incoming tunnel requests to the proxy. With the namespace shared, `localhost:8080` inside the cloudflared container reaches the proxy, which listens on `:8080`. This excerpt shows the relevant lines:

```yaml
cloudflared:
  command: tunnel --no-autoupdate run --url http://localhost:8080
  network_mode: "service:mcp-proxy"
```